**Q: First time doing this. I've got a call booked with outside counsel about letting someone go. Does the employment-legal plugin's termination-review skill suggest what I should actually ask?**

It does. When a non-lawyer has not yet reviewed the termination with an attorney, the termination-review skill in Anthropic's employment-legal plugin supplies a brief whose last item is what to ask. It suggests four questions. Is this a clean termination? Do we need more documentation first? Does the release need specific language? Do we need to stagger decisional units? The last one matters when other employees are being terminated as part of the same decisional unit or program, which the skill notes is relevant to group-termination release rules.